Suppose a Java service tries to turn reasoning off for Claude Sonnet 5.6 and lowers the effort level hoping the request will pass. It gets a 400, and so would the same request to Claude Opus 5.5 or Claude Opus 5.6. No effort level makes `ThinkingConfigDisabled` valid on these three models, and a fixed thinking budget draws a 400 too. Thinking is permanently on there, so Claude API Java SDK code either leaves out `.thinking(...)` or sends the equivalent `ThinkingConfigAdaptive`.

```java
.thinking(ThinkingConfigAdaptive.builder().build())  // same as omitting the call
```